# Pairing session: two developers test a Claude API stream in PHP

Mara and Theo are running this script, written with the Anthropic PHP SDK:

```php
$stream = $client->messages->createStream(
    maxTokens: 1024,
    messages: [['role' => 'user', 'content' => 'Hello, Claude']],
    model: Model::CLAUDE_OPUS_5_6,
);

foreach ($stream as $event) {
    echo $event->type . PHP_EOL;
}
```

**Theo:** Nothing prints for a while, and then every line shows up together. Did I call the wrong method?

**Mara:** No. `createStream` is the method for Server-Sent Events (SSE), and printing `$event->type` in a `foreach` loop is the right way to see each event's kind. That pattern points to the HTTP client, which is buffering the body until the response completes.

**Theo:** I never chose an HTTP client.

**Mara:** The SDK chose it. It uses PSR-18, the PHP standard for HTTP clients, and automatically discovers one that is installed. Streaming only works incrementally when that client returns the body piece by piece.

**Theo:** What are the fixes?

**Mara:** There are two. Install Guzzle, which the SDK sets up for streaming with no extra work when Guzzle is the discovered client. Or pass a streaming-capable PSR-18 client yourself through the `streamingTransporter` request option:

```php
use Anthropic\RequestOptions;
use GuzzleHttp\Client as GuzzleClient;

$myStreamingClient = new GuzzleClient(['stream' => true]);
$client = new Client(
    requestOptions: RequestOptions::with(streamingTransporter: $myStreamingClient),
);
```

**Theo:** That example is Guzzle again.

**Mara:** It is, built with `'stream' => true`. The option is not limited to Guzzle, though. The requirement is a PSR-18 client that can stream.